Single sign-on tokens can authorize a pause on a self-hosted Claude Managed Agents server, provided the token is an administrator's or the agent creator's. In the terminal that points at your server, unset `ANTHROPIC_API_KEY` and put the token in `ANTHROPIC_AUTH_TOKEN`. Then send an `Authorization` header where `x-api-key` would otherwise go:

```bash
curl "$ANTHROPIC_BASE_URL/v1/agents/agent_local_011CYm1BLqPXpQRk5khsSXrs/pause" \
  -sS \
  --fail-with-body \
  -X POST \
  -H "Authorization: Bearer $ANTHROPIC_AUTH_TOKEN" \
  -H "anthropic-version: 2026-10-21" \
  -H "anthropic-beta: managed-agents-2026-04-01"
```

Make the same header swap in later requests. The pause ends the sandboxes of the agent's sessions, idle ones too.